A new hire at a fleet-tracking company reruns the Terraform that created the Google Cloud bucket Anthropic writes to. He retypes the variables from memory, and the run stops with "Instance cannot be destroyed."

This Terraform file, `customer-bucket-setup-gcs.tf`, comes from the Claude Console and sets up customer-owned storage for Enterprise Frontier Safeguards (in beta). That message has the same fix as a second one, "organization_id differs from the value that Terraform's state keeps": pass the values that the first apply used. If these were the first apply's values, repeat them exactly:

```bash
terraform apply \
  -var "project_id=acme-claude-storage" \
  -var "project_number=123456789012" \
  -var "organization_id=8a3f2c1e-5b7d-4e9a-a1c6-2f4e8d0b7c35" \
  -var "bucket_name=acme-claude-retention" \
  -var "region=us-east5"
```

There is one exception. If the first apply's `organization_id` was itself wrong, change nothing and contact your Anthropic account team. Keep the folder and apply command, because the Console stops showing the command once the bucket is activated.